A team bringing in AI agents has two things worth identifying about itself: any recurring job that currently lacks a clear owner, and the person who would approve or reject a proposal that an agent makes without being asked. Claude Academy raises both as reflection questions in its course on human-agent teams, "Building Effective Human-Agent Teams."